# Porting the Python Sign in with Claude code to another client setup

The Python example for Sign in with Claude (beta) assumes a client assertion, a short-lived JWT from your identity provider. Two other setups need small edits.

## What changes

| Setup | Authentication fields | File-reading function |
|---|---|---|
| Client assertion | `client_assertion_type` and `client_assertion` | Kept |
| Client secret | `client_secret` in place of both fields | Has no assertion field to fill |
| Public client | Neither assertion field | Left out |

In the first setup, `client_assertion_type` is `urn:ietf:params:oauth:client-assertion-type:jwt-bearer`. The function supplying `client_assertion` returns `Path(os.environ["CLIENT_ASSERTION_FILE"]).read_text().strip()`. That environment variable holds the JWT file's path, and the read is repeated on every call because the file rotates.

## What you carry over

The code that builds the authorization URL contains none of those fields:

```python
import secrets
from urllib.parse import urlencode
from authlib.oauth2.rfc7636 import create_s256_code_challenge

AUTH = "https://auth.claude.com"
CLIENT_ID = "clid_01ABcDeFgHiJkLmNoPqRsTuV"
REDIRECT_URI = "https://app.example.com/claude/callback"

state = secrets.token_urlsafe(32)
nonce = secrets.token_urlsafe(32)
code_verifier = secrets.token_urlsafe(64)
code_challenge = create_s256_code_challenge(code_verifier)

query = urlencode({
    "response_type": "code",
    "client_id": CLIENT_ID,
    "redirect_uri": REDIRECT_URI,
    "scope": "openid email",
    "state": state,
    "nonce": nonce,
    "code_challenge": code_challenge,
    "code_challenge_method": "S256",
})
authorize_url = f"{AUTH}/oauth/authorize?{query}"
```

Run these lines anew on each click of the sign-in button. Leave the last two query entries in place: they implement Proof Key for Code Exchange (PKCE), which Sign in with Claude requires with `S256`. Notice that `code_verifier` is hashed into the challenge but never added to `query`. It is held back until the code exchange in Step 3.